**Where does the daily-brief agent keep track of things between runs? I'm guessing there's one store it's allowed to write to.**

That guess is right. The daily-brief quickstart in anthropics/claude-quickstarts attaches two memory stores to its Claude Managed Agents deployment, and the state store is the one with write access:

```yaml
resources:
  - path: ./memory_store_state.yaml
    access: read_write
    instructions: Your state. Bookmarks, ledger, notes, proposals, and run records.
```

According to those instructions, the store holds five kinds of content: bookmarks, a ledger, notes, proposals and run records. The quickstart's README explains two of them. Each source has a bookmark so that a late or skipped run loses nothing, and the ledger stops the agent repeating yesterday's items.